A hobbyist's shell-based changelog writer posts to the Claude API directly, with no SDK. After any failure it resends immediately, and it keeps doing so until someone presses Ctrl-C. The author wants it to behave the way the official clients do.

Two response headers steer the Claude SDK's retries. `x-should-retry`, which is `true` or `false`, decides whether the SDK tries again. `retry-after` decides how long it waits. Code that calls the API without the SDK should follow both headers itself, and should add backoff and a retry limit.

For the changelog writer that means four rules. Stop when `x-should-retry` is `false`. Wait as long as `retry-after` says when that header is present. Use growing delays when it is absent. End after a fixed number of attempts. The last rule matters for a 429 caused by the usage tier's monthly spend cap, which has no `retry-after` header and keeps failing until access resumes.